**Q: I'm new to in-house employment work and we're about to make our first hire abroad. What is tax counsel actually supposed to deliver under Anthropic's international-expansion skill?**

The international-expansion skill, part of Anthropic's employment-legal plugin, gives tax counsel three jobs, and it treats tax counsel as always required before the first hire. The first job is the permanent establishment (PE) risk analysis. The skill warns that certain roles, such as sales, may create a taxable permanent establishment in a country even before the company has a legal entity there. The second is to determine whether an entity is required for tax purposes. The third is to advise on how equity is treated for tax in that jurisdiction.